**Q: `send_query()` from the Claude Cookbook research agent keeps rendering an HTML card. Just want the text. How?**

Pass `display_result=False`. In the Cookbook's `research_agent/agent.py` module, which wraps a Python Claude Agent SDK research agent, `send_query()` takes a `display_result` parameter whose default is `True`. With that default, the response appears as a styled HTML card in Jupyter notebooks. Setting it to `False` returns only the text result, which suits programmatic use:

```python
from research_agent.agent import send_query

result = await send_query(
    "What is Anthropic? Only do one websearch and be concise",
    display_result=False,
)
```

Leave the parameter out when you are working in a notebook and want the card.